**Q: I came across something called Pyvar Arch API Gateway on claude.com. What is it, and what topics does it touch?**

Pyvar Arch API Gateway is a plugin listed in the Claude plugin marketplace on claude.com. The listing files it under three categories: Engineering, APIs and Code. Its one-line summary reads "Arch: FastAPI, Pydantic v2, JWT and API-key auth, orjson, rate limiting, OpenAPI", so the subject is architecture. The summary names six topics: FastAPI, version 2 of Pydantic, authentication by JWT and by API key, orjson, rate limiting and OpenAPI. The marketplace page for Pyvar Arch API Gateway carries an "Add to Claude" link that opens in a new tab.